Priya connects a ticketing server to Claude Code on every new laptop. The server's JSON definition contains an API token, and she dislikes pasting it into the command she types.

Claude Code 2.1.327 (November 17, 2026) added a way around this for MCP (Model Context Protocol) servers. In `claude mcp add-json <name> -`, the trailing `-` tells the command to read the server's JSON from stdin, so tokens can stay off the command line. Priya can keep the definition in a file and redirect it in:

```bash
claude mcp add-json tickets - < tickets-server.json
```

One limit applies: this stdin form is not available inside a Claude Code session. Priya has to run the command outside a session, rather than asking Claude to run it for her mid-conversation.